A sales director has never heard of the company's CISO, and the lawyer preparing his contract summary is tempted to cut that name from the list of approvers still awaiting an escalation.

The name stays, according to the stakeholder-summary skill in the commercial-legal plugin of Anthropic's claude-for-legal repository. Its escalation reconciliation compares the approvers a contract review named with the escalations actually routed. The instruction to Claude reads: "Do not omit a named approver from the reconciliation because the stakeholder wouldn't recognize the name."

The skill acknowledges that business stakeholders often do not know who the Privacy Officer or CISO is. The reconciliation is internal-facing, though: it tells the lawyer sending the summary whether all the routing is done. Every unrouted approver is listed with one line on the finding that named them, whether or not the business reader knows the role.